The user's expectation decides where file content enters a Claude API conversation whose history is kept append-only for preserved thinking. Take a project instruction file that the user wants Claude to obey: a user message is an acceptable home for it. Now take a stored memory or file that the user would not expect Claude to trust. From its very first version through every update, that content may reach Claude only within a `tool_result` block, never through a system or user message.